The PicPay plugin, according to its Portuguese-language listing on the Claude marketplace, integrates artificial intelligence directly with PicPay's core banking. The listing phrases this as an invitation to the reader: "Integre a inteligência artificial diretamente ao core banking do PicPay." An English rendering is "Integrate artificial intelligence directly with PicPay's core banking." The description is PicPay's own.